**Q: I've hired plenty of people, but I'm torn between two final candidates. I believe SuperMe's hiring skill is meant for late-stage calls like this as well as for early planning. Correct?**

Correct. The `hire-someone` skill in SuperMe, a plugin in the Claude marketplace, is described as being for when the user is hiring, and "two finalists, can't decide" is one of the casual questions its description lists. The remaining examples come from other points in a hiring process: "what do I look for in a first salesperson" concerns defining a role, "interview questions for a senior PM" concerns preparing interviews, and "contractor or full-time" concerns the type of hire. According to the description, informal wording like this is enough for the skill to apply.